Claude Tag limits each Slack channel session to the access an admin applied in one of four places: the channel itself, the channel's workspace, all of Slack (set on the **Slack** page), or a channel rule, which matches channels by name pattern. Anything applied elsewhere in the organization stays invisible to that session. Requests leaving the session's sandbox, the isolated environment where each Slack thread runs, cannot carry a credential that doesn't apply to the session's channel.